A family-office accountant has old token transfers with no dollar value attached and no idea where to find what those tokens were worth years ago. The tres-cost-basis skill, from the TRES Finance plugin for Claude Code, treats fixing these missing fiat values as a two-part flow. First, historical prices are looked up. Second, they are applied, using a bulk fiat edit.

For the lookup, Claude uses the pricing queries of the TRES MCP server: `getStatelessPricing` for one asset and `getBatchStatelessPricingByAssetClass` for several at once. These draw on the platform's pricing engine, which aggregates from CoinGecko, CoinMarketCap, exchanges and other sources. Since looking up and applying are separate steps, the accountant sees the proposed prices before any values are written to the transactions.